`02_protocol_draft.md` holds the complete protocol in the clinical-trial-protocol-skill from Anthropic's anthropics/healthcare repository, and it is concatenated in Step 4. It sits in the `waypoints/` data directory beside three markdown files, each written by one step and covering a range of protocol sections:

```
├── 02_protocol_foundation.md            # Protocol sections 1-6 (Step 2)
├── 03_protocol_intervention.md          # Protocol sections 7-8 (Step 3)
├── 04_protocol_operations.md            # Protocol sections 9-12 (Step 4)
├── 02_protocol_draft.md                 # Complete protocol (concatenated in Step 4)
```